**Hunting for hidden flaws in a public agency's systems**

A security engineer at a U.S. state agency suspects that the agency's software holds weaknesses nobody has spotted yet. She wants an AI model to help her team locate and repair them, and she needs to know which models are on offer and where they run.

An Anthropic article dated November 30, 2026 addressed this case. It announced that verified U.S. public sector security teams could use three models for cyber defense: Claude Mythos 5.2, Opus 5.5 and Sonnet 5.5. According to Anthropic, the models were available in AWS GovCloud (US). The article's headline said these defenders could "now find and fix hidden vulnerabilities with Claude Mythos in AWS GovCloud."

The condition that matters for her is verification. The announcement covered verified U.S. public sector security teams, so it applies to her team only if the team is verified.